**Q: My understanding is that a Zoom Cobrowse SDK session is strictly one agent to one customer, and that a page refresh by the customer kills it for good. Is that how it works?**

Neither part matches the get-started guide in the Zoom plugin (anthropics/knowledge-work-plugins). Multiple agents can take part: up to 5 agents can join a single customer session. As for a refresh, if the customer reloads the page, the session attempts to reconnect automatically within a 2-minute window. The guide words this as an attempt, and it limits that attempt to the 2-minute window.